**How many versions of Claude Mythos does Google's managed offering list, and is the newest one the only restricted one?**

Claude Models on Google Cloud (Google managed) lists three numbered versions of Claude Mythos, and all three have limited availability. Mythos 5.2 is `claude-mythos-5-2`, Mythos 5.1 is `claude-mythos-5-1`, and Mythos 5 is `claude-mythos-5`. Dropping to an older Mythos version doesn't avoid the restriction.

Claude Fable comes in the same three version numbers. Call Fable 5.2 with `claude-fable-5-2`, Fable 5.1 with `claude-fable-5-1`, and Fable 5 with `claude-fable-5`. The limited availability label is attached to the Mythos entries and not to the Fable ones.